A site reliability trainee has an agent that can explain one alert, but three alerts are open at once and he wants them all worked on together.

Part 2 (multiagent) of Anthropic's Ship Your First Managed Agent workshop addresses this: one agent can work one page, while three pages at once need a team. He pastes a prompt into Claude Code:

```
give it a team of investigators
```

Claude Code adds a second agent, the investigator, and puts it on the roster of the commander, the agent that runs the incident. He starts a new session and says, "Three pages are open. Run the incident." The commander opens one thread per page, and when the investigators report back, it compares their root causes.